**Q: Ctrl+Enter is supposed to push my queued messages through immediately in Claude Code, but it acts like plain Enter. Bug?**

More likely it's your terminal. Terminals that don't report extended keys deliver `Ctrl+Enter` as plain `Enter`. Use `Ctrl+X Ctrl+S` instead, which is the binding that works in any terminal.

Both shortcuts are defaults for `chat:sendNow`, an action in the `Chat` context (the main chat input area). It sends your queued messages right away, along with your draft. When nothing is running, the key submits the draft. In shell mode, it only queues the command.

Check your version as well, because `chat:sendNow` requires Claude Code v2.1.275 or later.